**Message Threads and Message Batches**

Message threads, a beta of the Claude Messages API, keep a conversation on the server for a short time so each later request carries only the new messages. The feature is a `thread` field on the ordinary `POST /v1/messages`, sent with the `message-threads-2026-08-12` header on every request of the thread. Threads don't support Message Batches. Their intended use is long multi-turn loops, such as an agent's tool loop or a long chat.